After a rebrand, Kwame on the marketing operations team needs the new backdrop images added to the company's Zoom account and the old ones removed, by script rather than by hand.

The Zoom Accounts API handles virtual background files on a single path, according to the Accounts reference in the Zoom plugin, a partner-built Claude plugin in anthropics/knowledge-work-plugins:

```
POST   /accounts/{accountId}/settings/virtual_backgrounds   uploadVB
DELETE /accounts/{accountId}/settings/virtual_backgrounds   delVB
```

The HTTP method decides the action. `POST` (operation `uploadVB`) uploads virtual background files, and `DELETE` (operation `delVB`) deletes them. Kwame's script calls the first for the new images and the second for the old ones, both under the base URL `https://api.zoom.us/v2`. The scopes each operation needs should be checked on its Zoom API Hub page before implementation.